**Fields of each `PermissionUpdate` operation (TypeScript Agent SDK)**

`PermissionUpdate`, the TypeScript Agent SDK type for permission-changing operations, requires different fields depending on `type`. Every operation also has a `destination`.

| `type` | Fields |
| - | - |
| `addRules`, `replaceRules`, `removeRules` | `rules: PermissionRuleValue[]`, `behavior: PermissionBehavior` |
| `setMode` | `mode: PermissionMode` |
| `addDirectories`, `removeDirectories` | `directories: string[]` |

The rule operations therefore share one shape, shown here for `addRules`:

```typescript
{
  type: "addRules";
  rules: PermissionRuleValue[];
  behavior: PermissionBehavior;
  destination: PermissionUpdateDestination;
}
```